The Anthropic SDK for TypeScript can be used from source in two ways, according to CONTRIBUTING.md in the anthropics/anthropic-sdk-typescript repository. One is to install it from git, and the other is to link to a cloned copy of the repository. Installing from git takes a single npm command over SSH:

```sh
$ npm install git+ssh://git@github.com:anthropics/anthropic-sdk-typescript.git
```